The HR system at a drone-mapping company already knows who joined and who left this week. An IT engineer wants those events to drive access to the company's Claude organization too, replacing the chat messages that ask an administrator to add or remove someone by hand.

Claude Platform's Admin API handles this work. It covers member management, invite management and key management for an organization, which maps onto the engineer's cases: invites for arrivals, and members and keys to review for departures.

The guide at `https://platform.claude.com/docs/en/manage-claude/admin-api.md` explains all three. It also describes Admin API authentication, which the integration has to get right first, and SDK/CLI usage, so the engineer can decide whether to write the job with an SDK or script it with the CLI.